Claude Managed Agents, in its self-hosted form, leaves three components for you to operate: the server, the database behind the server, and the sandboxes. Separate programs known as workers pick up work from the server and carry out the agent's shell and file tools inside those sandboxes. Access has to be requested, and the request goes to your Anthropic account team. Members of a Claude Console organization that already has access sign in to the Claude Console and switch to that organization.